Specialized expertise, years of effort, and continuing operational complexity are the obstacles Anthropic identifies for any organization that tries to build its own infrastructure for running the most capable AI models on premises. Anthropic says these barriers are removed when AWS deploys and runs the infrastructure in the customer's data center, which is the arrangement offered as Claude via AWS AI Factories.